An organization deciding which of its rate limits needs raising, looking for its periods of peak API use, or trying to get a larger share of input tokens read from the cache has per-model charts for those purposes in the Claude Console. Developer, Billing, and Admin users can open them at platform.claude.com/usage. They are the rate limit use visualizations, kept in their own section of the Usage page.